Three areas of guidance on Claude Code slash commands are recorded as finished. Validation patterns address checking input, files and resources and handling errors; integration patterns address coordination with agents, skills and hooks; plugin command patterns address discovery, organization and the environment variable `${CLAUDE_PLUGIN_ROOT}`. Each carries a check mark under "Completed enhancements" in the plugin-dev command-development skill's README in anthropics/claude-plugins-official.